**Q: Does industry matter to the invention-intake screen?**

Yes. In the ip-legal plugin of Anthropic's claude-for-legal repository, the invention-intake skill looks at the competitive landscape as part of its strategic-value screen, which tests how well an invention fits the company's patent strategy. For patent-heavy landscapes, with semiconductors and pharmaceuticals as its examples, the skill's guidance is to "file early or lose the race." For patent-light landscapes, such as many open-source-heavy software segments, it says a company can sometimes skip patenting entirely and spend the money elsewhere. Note the word "sometimes": the skill does not say that skipping is always the right call in those segments.